**A list that moves while you read it**

Users keep working while your integration pages through recently active remote sessions in the Claude Compliance API for Claude Enterprise, and the list keeps up with them until it catches up to now. A session in use during the run may therefore be listed twice, and overlapping runs repeat sessions as well. Entries last active a little before the requested time can also be included. Keep every page's parameters identical, passing each token back as `page`; an `order_by=updated_at` run has no more pages only when `next_page` is `null`.